Omitting `thinking` from a Claude API request does not have one fixed meaning. For Claude 5 and later models and for Claude Mythos Preview, thinking is on when the parameter is absent. For other models, it is off. The C# and Go SDKs name the parameter `Thinking`, and the same defaults apply. Whether thinking can be turned off at all, and at which effort levels, varies with the model, so that needs checking for the specific model in use.